Five requests to `claude-opus-5-6`, five printed lines: each line gives a level name, output tokens, thinking tokens and seconds to one decimal place. The Python loop below produces them with the Anthropic SDK, assuming `client` and `prompt` already exist. Every argument repeats unchanged except the value in `output_config`, which is why this loop is an effort sweep, effort being Claude's token spend per response. Levels differ by model, so trim the tuple to match.

```python
for effort in ("low", "medium", "high", "xhigh", "max"):
    started = time.monotonic()
    response = client.messages.create(
        model="claude-opus-5-6",
        max_tokens=16000,
        output_config={"effort": effort},
        messages=[{"role": "user", "content": prompt}],
    )
    seconds = time.monotonic() - started
    details = response.usage.output_tokens_details
    thinking = details.thinking_tokens if details else 0
    output = response.usage.output_tokens
    print(f"{effort}: {output} output, {thinking} thinking, {seconds:.1f}s")
```